# Troubleshooting: SSH prompts don't work in Claude Desktop

**Symptom.** A user adds a host for an SSH remote session in Claude Desktop, and either `ssh` refuses the host without asking about its key, or a sign-in that needs a prompt fails.

**Cause 1: an application allowlist blocks the sign-in helper (macOS and Linux, Claude Desktop 4.16336.0 or later).** In these versions, `ssh` displays its prompts through a helper program inside the app. When the helper can't start, the app has no way to ask whether to trust a host key that isn't on record, and `ssh` refuses that host. Let both Claude Desktop and `ssh` start the helper:

- macOS: `Claude.app/Contents/Helpers/claude-ssh-askpass`
- Linux: `claude-ssh-askpass` in the `resources` folder of the app's installation

**Cause 2: a wrapper script interferes with standard error (macOS and Linux, Claude Desktop 4.16336.0 or later).** Check whether the first `ssh` on the user's `PATH`, or the program named in the `sshClientPath` setting, is a script. Such a script must leave `ssh`'s standard error untouched. Otherwise, sign-ins that need a prompt fail.

**Cause 3: the Microsoft Store app is set to use OpenSSH.** The Store version connects with the app's built-in SSH client unless the `sshTransport` setting is `system-openssh`. Under that value it can't ask for a password, a one-time code, a key passphrase, or approval of an unrecorded host key. Switch to a sign-in method that needs no prompt, such as a key held by the SSH agent, and have the user connect to the host once from a terminal before adding it in the app.